Lena has inherited a Zoom integration from a colleague and wants a short, trustworthy list of the calls that return QoS summaries, without reading a whole documentation tree. The partner-built Zoom plugin for Claude, in the GitHub repository anthropics/knowledge-work-plugins, has a file for this: `skills/rest-api/references/qss.md`, under `partner-built/zoom-plugin/`.

That file describes itself as the authoritative endpoint inventory for the Zoom QSS API, meaning a listing of each operation with its method, path, summary and operation ID. It states that it mirrors the official Zoom API Hub OpenAPI document for that product area, and that its methods and paths are generated from the API Hub's `paths` object. Lena can therefore copy method and path names from `qss.md`, since by the file's account they come from Zoom's own specification.